**Q: I like to build up background first and reveal the conclusion at the end of my status reports. Would the Operations plugin's status-report skill agree with that?**

It recommends the opposite order. The first tip in the status-report skill, from Anthropic's Operations plugin, is to lead with the headline. Its reasoning is: "Busy leaders read the first 3 lines. Make them count." By that advice, a conclusion saved for the end sits well past the part a busy leader reads. The template that `/status-report` uses follows the same idea, placing a 3-4 sentence Executive Summary and the green, yellow or red Overall Status ahead of the metrics, in-progress work and risk tables.